**What to save after registering a key**

Once a customer-managed encryption key (CMEK) is registered through the Claude Platform Admin API, one returned value has to be copied, because the validate call and the attach call each need it. That value is the external key ID: the `id`, shaped like `ekey_<id>`, of the `external_key` object, which also includes `display_name`. In the Python SDK it is read as `external_key.id`, shown here for an AWS KMS key:

```python
client = anthropic.Anthropic()

external_key = client.organization.external_keys.create(
    display_name="<friendly-name>",
    geo="us",
    provider_config={"type": "aws", "kms_arn": "<key-arn>"},
)
print(f"id: {external_key.id}")
```